A law student has saved a large stack of cards on case names and holdings, and on the bus she wants to be tested only on the ones that have come up for review. The Studytote plugin for Claude has a skill for this called flashcard-review. Its listing says the skill runs a spaced-repetition flashcard review, a method that brings cards back for practice at intervals, using the student's saved cards that are due. The review works from cards she has already saved. The listing gives three example requests for it: "quiz me", "review my flashcards" and "test me on my cards". Any of those phrasings is the kind of request flashcard-review is written to handle.